A request to Claude on Microsoft Foundry can complete without any error even though an image returned by a tool was swapped for text. The absence of an error therefore does not show that the image was kept. This silent substitution applies to images from MCP tools on deployments that use the Hosted on Azure option.